A system that exists but has not been connected yet is treated differently from one the business lacks: its config switch is left on. A shopping agent's backend method raises, which the executor reports as the tool being temporarily unavailable. A merchant agent's method names the system in its exception. If the system is live but no indexed flow uses it, reads still go through and only the merchant's `stage_*` methods refuse. For both merchant cases, `/scaffold-commerce-agent` in `anthropics/commerce-agents` specifies `ChangeNotApplicable`.